A database operations assistant ends its turn with "The backup is running. Shall I drop the old table afterward?" The developer's shortcut treats any `user` message that follows such a question as the person's go-ahead.

That shortcut breaks with async tools on the Claude Messages API. The backup call was answered with a `tool_result` whose `status` is `"running"`. When it finishes after Claude has ended its turn, the application sends the late result in a new `user` message, and that message can contain only late results. It has the `user` role, yet no person wrote it. It must not count as approval of a risky call in Claude's next response. If Claude then calls the drop tool, the function refuses until the application's records, filled from the approver, show that the drop was approved.